**Waiting on a setup token when the certificates are your own (Claude Enterprise MCP tunnel)**

*Our deployment is stalled on a ticket asking an Owner for a setup token. We're supplying the tunnel's certificates ourselves. Is the token still mandatory?*

You can drop that request. A Claude Enterprise MCP tunnel that uses your own certificates needs no setup token. That token exists to let the tunnel stack's setup component add, view, and revoke the tunnel's certificate authorities (CAs). Keep in mind that maintenance changes with this choice. The 90-day server certificate, the 5-year CA and their renewal routines describe certificates that the setup component creates, and the upkeep for your own certificates differs. The connect token, which lets a tunnel client connect and receive requests, is a separate credential that an Owner creates in claude.ai.